**Cowork sessions missing from my chat pull**

*Just started with the Compliance API. I thought "chats, files and projects" meant everything people do with Claude, Cowork included. What do these endpoints really cover, and who can call them?*

They cover claude.ai content: chats, file uploads, projects and project attachments, which you can retrieve and delete. Only Claude Enterprise organizations have access. The endpoints support eDiscovery (electronic discovery) exports, data loss prevention (DLP) enforcement and account-deletion responses.

Sessions in apps such as Cowork and Claude Code fall outside them. Transcripts for those come from the Compliance API's session transcript retrieval, so look there for the Cowork activity you're missing.